A salon owner who sells hair products admits that whenever someone hands her a reorder number, she opens a spreadsheet and works it out again herself. She would like to stop spending evenings that way.

The reference for the inventory-planner skill in Anthropic's small-business plugin describes this habit as its reason for showing the math on every reorder line. A bare "order 240" gets rebuilt by hand every time, it says, while an owner approves a line in about ten seconds when the reasoning is visible.

A line in the skill's format states the daily sales rates, stock on hand, days of cover, lead time, target and cost. The order itself carries its arithmetic, as in this example: "240 units (258 − 38 on hand = 220, rounded up to 6 cases of 40)."